**Lecture notes: how several models add up to one number**

Enforcing a session budget in Claude Managed Agents (beta) means comparing a single running total with a single cap. The total is the session's list cost, everything the session consumes priced at public list rates. Three consequences follow when more than one model contributes.

*Each contributor is priced separately and pooled.* In a multiagent session, a thread's consumption is valued at the rates of the model that serves that thread. Advisor consultations are valued at the advisor model's rates. All of it lands in the one session budget: threads have no caps of their own, and the advisor has no separate allowance.

*Every named model must have a price at creation.* The platform can track only consumption it can price, so a budgeted create is checked in three places:

- the session's agent,
- each agent in the `predefined_agents` list of `subagents` or `workflows`,
- the advisor set in the agent's multiagent configuration.

One unpriced model in any of them rejects the request with a 400 error stating that no list price is available for the model. A priced main agent does not compensate for an unpriced advisor.

*Losing the price later breaks the measurement.* Suppose a budgeted session's usage comes to include a model with no list price. Spend can no longer be measured, and the session can pause with a `stop_reason` of `budget_reached`. Raising the cap is not a way out, because any change to the budget is rejected in this state. Removing the budget resumes the session. That step is permanent, as a session whose budget was removed cannot be given another.